A sales coach wants to review phone conversations in three ways: a general pull of call recordings, the recordings of one trainee, and the recording of a single call that a customer mentioned. Her developer needs to know which request fits each case.

The Zoom Phone API reference in the partner-built Zoom plugin (`skills/rest-api/references/phone.md` in the anthropics/knowledge-work-plugins repository) lists an operation for each one:

```
GET /phone/recordings                  getPhoneRecordings
GET /phone/users/{userId}/recordings   phoneUserRecordings
GET /phone/call_logs/{id}/recordings   getPhoneRecordingsByCallIdOrCallLogId
```

The first gets call recordings and has no identifier in its path. The second gets a user's recordings, so the trainee's `userId` goes in the path. The third gets a recording by call ID, which suits the one call the customer raised. All three paths sit under the base URL `https://api.zoom.us/v2`.